**Blocking SSH in the Claude desktop app**

Disabling **Computer access** for a role or a whole Team or Enterprise organization does not shut SSH out of the Claude desktop app. Two controls cover the different places SSH is used. For Claude Code's desktop sessions, SSH sessions are turned off through managed settings. For chats and Cowork tasks, the switch is **SSH in chats** under **Organization settings > Capabilities**, where available; after Claude Science set-up, it can also be reached as **SSH** on the **Organization settings > Claude Science** page.